**Design note: memory in Cowork projects**

Memory is one of six editable items in a Cowork project, alongside Description, Folders (local folders Claude reads and writes), Instructions, Links (reference URLs) and Projects from Chat (claude.ai projects whose knowledge it draws on). The memory store is scoped to the project and persists across sessions.

The rules below hold only where an organization deploys Claude Desktop with its own model provider.

**Reading crosses the boundary.** Inside a project, Claude can read what it remembers about the user. In chats and tasks outside projects, it can read the projects' memory. Claude can't change either memory from the other side.

**Sharing is the default.** It is on for every project, including ones that already exist, until the user turns it off. The switch is **Use account memory**, under **Memory** on the project's page. If the organization has turned on the project coordinator, the switch is in the project's settings, under **Memory**.

**What gets saved.** Claude stores what the user tells it rather than its own findings. It is told to save private details, such as health, pay or a card number, only when asked. When the user says that a private detail it already holds has changed, Claude updates it.

**Forgetting is permanent and scoped.** Asked to forget something, Claude can permanently delete the memory that holds it. In a project, it can delete only from that project's memory.

**Changes are visible with the project coordinator.** The thread says **Updated project memory** when Claude adds to the index of the project's memory or changes it there, and selecting that line shows what changed. For edits in the project's folders, typing `/diff` in the thread shows what Claude changed.